**Q: Added an MCP connector after setting up the claude-for-legal law-student plugin. How do I get it noticed without redoing my profile?**

A: Use the `--check-integrations` flag of the cold-start-interview skill:

```
/law-student:cold-start-interview --check-integrations
```

It is meant for use after adding or removing an MCP connector. The flag re-runs only the integration-availability check from Part 0, the opening part of the interview that covers who is using the plugin and what is connected. It then updates the `## Available integrations` section of `~/.claude/plugins/config/claude-for-legal/law-student/CLAUDE.md`. Your role and the rest of the profile are not touched.